Eight tools come with the Claude marketplace connector tagged "Explore scientific research." Four have names referring to threads: `create_thread`, `add_to_thread`, `get_thread`, and `find_threads`. The remaining four are `search`, `get_full_text`, `get_references`, and `get_citations`. Together they make up the tool list of Consensus, the connector that brings peer-reviewed scientific literature to Claude.